An editor at a trade magazine has Claude state the main finding of each article in one sentence. Her script compares that sentence with her own and marks nearly everything wrong, including answers she agrees with.

The script fails because two different sentences can both be right. For such answers in an eval (a test that models take), Claude Academy's Introduction to Evals course recommends an LLM judge: a second model that checks an answer and decides whether it is correct. The judge is quick, flexible, and scalable, and it works from a rubric, a written set of rules for what counts as correct and incorrect. One precaution applies. Just as a teacher marks a few essays before handing the rest to an assistant, the editor should grade a sample by hand before she trusts the judge.